**I keep getting `RefreshOnHoldError` for the same customer. Should I catch it and try again?**

No. In Anthropic's full refresh sample for Linked billing (Claude Platform OAuth beta), Python's `refresh_connection()` raises `RefreshOnHoldError` when the customer's refresh token must not be sent again, and it keeps raising on every later call for that customer. C#, Java and PHP name it `RefreshOnHoldException`. The stored record retains `on_hold` and `hold_reason` so you can see why; in Python the reason is `"lost"` or `"invalid_grant"`.

Look at the error's `new_tokens` attribute too. When only the write to your secret store fails, the sample tries the write again without refreshing a second time. An error raised in that situation carries the tokens in `new_tokens`, and your job is to store them.